When a compliance marker (a "taint"), such as the one recording an organization's HIPAA configuration, is added, the Claude Compliance API feed shows both the marker and its scope. The marker itself is in `taint`. A marker applied to a workspace comes with that workspace's tagged ID in `workspace_id`, whereas one applied at organization scope leaves that field unset. The activity type in `GET /v1/compliance/activities` is `org_taint_added`.